Can an invoice-processing job that runs on Haiku get its results as JSON matching a schema? It can with `claude-haiku-4-5-20251001` or `claude-haiku-5-5`. A job that runs on Sonnet has four choices: `claude-sonnet-4-6`, `claude-sonnet-5`, `claude-sonnet-5-5` and `claude-sonnet-5-6`. In every case the developer sends a JSON schema with the request and the response follows it. These six are the Haiku and Sonnet models that support structured outputs, a stable feature of Claude Platform.